The connection configured in the Enterprise Admin Console overrides part of a computer's Claude Code managed settings while a developer is signed in to the organization. In the managed `env`, it replaces six values: the cloud provider, region, project, resource, provider base URL, and custom request headers. The console's **Model list**, when the admin has one, likewise takes the place of the computer's `availableModels` setting.